**Which usage endpoint a new Claude Enterprise integration should call**

A developer starting a fresh usage-reporting integration for a Claude Enterprise organization should build on the Usage and Cost Analytics API, specifically this Claude API endpoint:

```
GET /v1/organizations/analytics/usage
```

An older family of endpoints, the Claude Enterprise usage and cost reports, also exposes token usage but is now labeled legacy. The per-user token report, `GET /v1/organizations/analytics/user_usage_report`, is one member of that legacy family, so new code should prefer the newer endpoint over it.